**Dynamic workflows in Claude Code**

Dynamic workflows are a Claude Code feature (CLI v2.1.154 or later) for tasks that need more agents than a single conversation can coordinate. Claude does not direct the work turn by turn. It writes a JavaScript orchestration script for the task and hands that script to the Workflow tool, and the tool's runtime executes it in the background. The agents that the script starts are called subagents. Because there can be many of them, a workflow consumes substantially more tokens than a single-agent session does.